Two engineers at a genealogy startup disagree. One wants to write a custom buffer that assembles Claude's family-history narratives from raw events and catches network failures. The other would like less code to own.

The second engineer has the recommended practice on her side. The Claude SDKs come with message accumulation (building the full message from streamed events) and error handling, and applications dealing with streaming errors should rely on both. In the Python SDK, accumulation looks like this:

```python
client = anthropic.Anthropic()

with client.messages.stream(
    max_tokens=128000,
    messages=[{"role": "user", "content": "Write the family history..."}],
    model="claude-opus-5-6",
) as stream:
    message = stream.get_final_message()
```

`get_final_message()` returns the complete `Message` object, identical to what `client.messages.create()` gives back. The pattern is especially useful with large `max_tokens` values, where the SDK requires streaming to avoid HTTP timeouts.